A newly hired account manager inherits a customer and has an hour before the introduction call. She asks Claude to tell her about the company and wonders what a full answer will contain.

The account-research skill of the Common Room plugin, in Anthropic's knowledge-work-plugins repository, defines an Account Overview template with eight parts:

- **Snapshot**: 2–3 sentences on what they do, plan or stage, and relationship status
- **Key Details**
- **CRM & Ownership**
- **Scores**: raw values or percentiles
- **Signal Highlights**: the 3–5 most important signals, with dates
- **Top Contacts**: the top 5, flagging new arrivals and anyone who left
- **RoomieAI Research**: the primary summary from Common Room's RoomieAI research and the names of other topics
- **Recommended Next Steps**: 2–3 specific, signal-backed actions

Parts for which Common Room returned no data are omitted.